**Customer-hosted services and how the Claude Office add-in reaches them**

The Claude Office add-in's manifest can name services that the customer runs, among them a bootstrap endpoint, MCP servers and a telemetry collector. The add-in treats the address of each one differently.

The bootstrap address is used literally. `bootstrap_url` points to an HTTPS endpoint, and the add-in fetches the URL exactly as written when it starts up. The endpoint returns JSON for the individual user, covering provider keys, `mcp_servers` and `skills`, and these values take precedence over the manifest for that user.

MCP server addresses can be assembled from templates. `mcp_servers` is a JSON array whose entries take the form `{url, label, headers?, discover?}`, and the add-in connects to those servers directly. Both `url` and `headers` values may interpolate other config keys with templates such as `{{gateway_url}}` and `{{gateway_token}}`. The presence of `headers` selects static auth, and its absence triggers OAuth discovery.

The collector address is extended by the add-in. `otlp_endpoint` takes the base HTTPS URL of an OpenTelemetry collector, to which the add-in appends `/v1/traces` before posting OTLP/HTTP. There is no gRPC support, since the add-in runs in a browser WebView, and leaving the key unset configures no custom collector. Every span's OpenTelemetry Resource already includes `service.name`, `service.version` and `git.sha`. A collector that needs specific attributes for routing or attribution can get them through `otlp_resource_attributes`, written as `key1=value1,key2=value2` like `OTEL_RESOURCE_ATTRIBUTES` and merged on top.